# Deployment reference: sending the progress updates beta on each platform

Progress updates are the brief notes that Claude writes between tool calls for whoever is watching an agent. The Messages API fills them in when `thinking.display` is `"updates"`. That value is in beta, so the `thinking-display-updates-2026-08-18` beta belongs on every request in a tool loop, not only on the first.

| Platform | Status |
|---|---|
| Claude API | Beta |
| Amazon Bedrock | Beta |
| Amazon Bedrock (bedrock-runtime) | Beta, sent in the request body |
| Claude Platform on AWS | Beta |
| Claude Models on Google Cloud (Anthropic managed) | Beta |
| Claude Models on Google Cloud (Google managed) | Beta |
| Microsoft Foundry | Beta |

On bedrock-runtime, the beta name is an entry in the body's `anthropic_beta` array:

```json
"anthropic_beta": ["thinking-display-updates-2026-08-18"]
```

In the Anthropic Python SDK, the call goes through the beta namespace, and the name goes in the `betas` list. In this call, `tools` and `messages` hold the app's tool definitions and conversation.

```python
client = anthropic.Anthropic()

response = client.beta.messages.create(
    model="claude-opus-5-5",
    max_tokens=16000,
    thinking={"type": "adaptive", "display": "updates"},
    betas=["thinking-display-updates-2026-08-18"],
    tools=tools,
    messages=messages,
)
```

The model has to be a supported one. In the Mythos family, those are `claude-mythos-5-2` and `claude-mythos-5-1`. Sonnet has `claude-sonnet-5-6` and `claude-sonnet-5-5`, and Opus has `claude-opus-5-6` and `claude-opus-5-5`. Fable has three: `claude-fable-5-2`, `claude-fable-5-1` and `claude-fable-5`.